Community theaters use a program-notes writer that runs on Amazon Bedrock, with a Claude Models on Google Cloud (Google managed) backend planned. The company already has an organization on Claude Platform on AWS and none on the Claude API. It would rather not open another one just to register theaters.

It doesn't have to. User profiles, whose IDs attribute requests to end customers, are usually created in a Claude API organization for these two platforms. An organization on Claude Platform on AWS can hold them instead. Each AWS account or Google Cloud project that sends IDs is then linked to that organization.

The trade-off is visibility: user profiles on Claude Platform on AWS don't always report restrictions or bans. Both target platforms can refuse requests for a profile with an open restriction or ban. Weigh this early, because you can't unlink an account or project yourself.